During a hackathon demo night run on the Zoom Video SDK for Web, Samir, the organiser, wants a label saying who is presenting and whether they have paused. He also wants to control who may put their screen up.

The Stream object reports and controls this state. `getActiveShareUserId()` returns the sharer's user ID as a number, and `getShareUserList()` returns the sharers as `Participant[]`. `getShareStatus()` returns a `ShareStatus`, an enum with three string values:

```typescript
enum ShareStatus {
  Sharing = 'Sharing',
  Paused = 'Paused',
  End = 'End'
}
```

For control, `setSharePrivilege(privilege)` sets the share privilege, and `lockShare(isLocked)` locks sharing. `lockShare` is a host method, so Samir calls `stream.lockShare(true)` while he is host.